# The identity-provider keys in Claude Desktop on 3P

Claude Desktop on third-party (3P) can send model requests to infrastructure that an organization hosts, such as an LLM gateway. Two keys, both available since version 2.7032.0, describe how a user signs in at the organization's own OpenID Connect (OIDC) identity provider.

`inferenceIdpOidc` is an object that identifies the provider. The app uses it when `inferenceCredentialKind` is `external-idp`, and it sends the signed-in user's token as the Bearer credential to the gateway, proxy, or server. That receiver must check the token's audience (`aud`). Without the check, any token from the tenant is accepted.

The object's required attribute is `clientId`, a string holding the OAuth client ID of the desktop app's registration, which is a public client using PKCE. The provider's location is given in one of two ways. Either `issuer` names an HTTPS issuer with OIDC discovery, or `authorizationUrl` and `tokenUrl` together supply the HTTPS endpoints. An `issuer` value is the discovery URL minus `/.well-known/openid-configuration`, and it ends in a slash when the discovery document's `issuer` does.

The second key, the enum `inferenceIdpAuthFlow`, controls where the sign-in runs: `browser` (the system browser, and the default) or `broker` (the OS Microsoft Entra broker). The redirect URI for the chosen flow has to be registered at the provider.

How `inferenceIdpOidc` reaches the device matters too, because the key is consent-required. Delivered by a bootstrap server, it takes effect only once the user approves it, unless machine-scoped device management set that server's address. The `trustBootstrapDelivery` key overrides that default. No approval is needed for a value from an MDM profile, the local configuration file or the Enterprise Admin Console.